A QA lead is drafting test prompts for coding assistants and notices that all of his are tidy and complete, unlike anything his colleagues type. For a model of rougher tasks he can look at CursorBench, the internal benchmark of Cursor, the AI coding agent company. Anthropic's July 2026 customer story describes two of its tasks. In the first, the prompt is only a pasted stack trace and the single word "fix." The model must infer the intent, find the root cause, and validate the change on its own. In the second, the prompt tells the model the wrong module is broken. This checks whether the model challenges the user's assumption or follows it into a dead end.